# How to upload a new plugin version with the Plugins API (Python SDK)

These steps apply to Claude Enterprise organizations. Uploading needs an Enterprise Admin API key with the `write:plugins` scope, and `read:plugins` covers the two reads.

**1. Confirm that the plugin accepts uploads.** `POST /v1/organizations/plugins/{plugin_id}/versions` adds versions to organization-owned plugins in a `manual` marketplace. A member-owned plugin answers `403`. A plugin whose marketplace is synchronized from Git answers `400`, and the change belongs in the repository.

**2. Check the archive.** The body uses the `files[]` and `release_notes` fields and the upload requirements that apply when creating a plugin. In addition, the `name` in the manifest must equal the plugin's `name`. A different name or a broken requirement returns `400`, and a request body over 200 MB returns `413`.

**3. Save `latest_version_id` first.** If the upload fails, you need this value to find out whether the version was stored.

**4. Upload, then read the plugin again.**

```python
import anthropic

client = anthropic.Anthropic()
plugin_id = "plugin_01Hq3vX8kZcN2mB7pR4tY9wL"

latest_before = client.organization.plugins.retrieve(plugin_id).latest_version_id

with open("dist/sales-toolkit.zip", "rb") as archive:
    version = client.organization.plugins.versions.create(
        plugin_id,
        files=[archive],
        release_notes="Adds the call-prep command.",
    )

plugin = client.organization.plugins.retrieve(plugin_id)
print(plugin.served_version_id == version.id)
```

The create call returns the new version. The last line answers a separate question: whether members are being served it. A plugin's `served_version_id` names the version that members receive, so a match with the `id` from the create response means that your upload is served. `False` means that it was stored while another version is served.